A solo developer behind a birdwatching trip planner wants Claude to review old agent conversations and clean up the agent's notes. Before writing any code, he needs to know whether the capability is open to him and what his requests must declare.

The feature is Dreams in Claude Managed Agents, which reads a memory store plus past sessions and produces a reorganized store. It is offered on the Claude API as a research preview. Access is requested through the form at https://claude.com/form/claude-managed-agents, so submitting that form is his first step.

Two beta header values belong to the feature:

```
managed-agents-2026-04-01
dreaming-2026-04-21
```

In the Python SDK, the method for starting a dream sits under the beta namespace, as `client.beta.dreams.create`.